**Troubleshooting: a Claude Code plugin is missing a dependency**

*Symptom.* A plugin depends on another plugin that is absent, and reinstalling the first one only reports "already installed".

*Check the version.* Run `claude --version`. The paths that repair dependencies arrived in two releases:

- In 2.1.116 (April 20, 2026), `/reload-plugins` and background plugin auto-update began auto-installing missing dependencies from marketplaces that had already been added.
- In 2.1.117 (April 22, 2026), `plugin install` on an installed plugin began fetching its missing dependencies instead of stopping at "already installed". The same release made `claude plugin marketplace add` auto-resolve missing dependencies from configured marketplaces, and reworded dependency errors to say "not installed" with an install hint.

*Fix.* On 2.1.117 or later, repeat `plugin install` for the plugin. On 2.1.116, run `/reload-plugins`. If the dependency lives in a marketplace (a catalog of plugins) that was never added, add it with `claude plugin marketplace add`.

*If the install is still refused.* Ask the administrator about managed settings. Starting with 2.1.117, Claude Code enforced `blockedMarketplaces` and `strictKnownMarketplaces` on install, update, refresh, and autoupdate, so a marketplace policy can stop an update as well as a first install.

*While investigating.* The `/doctor` diagnostics command does not have to wait for an idle session, since 2.1.116 allowed it to open while Claude was responding. That release also made `/config` search match option values, so typing "vim" found the Editor mode setting, and it had `/terminal-setup` configure editor scroll sensitivity for smoother fullscreen scrolling in VS Code, Cursor, and Windsurf terminals.